**How the Claude apps gateway chooses a provider for a request**

When a developer asks for a model, the Claude apps gateway walks its configured providers from top to bottom. It skips an entry if that entry's `groups` list leaves the developer out, and it forwards the inference request to the earliest remaining entry able to resolve the model. To have one provider preferred over another that resolves the same model, place it higher. The ordered list that drives this behavior is `upstreams` in `gateway.yaml`.